# Converting a Ruby call from `messages.create` to `messages.stream`

Suppose a command-line program built on the Anthropic Ruby SDK asks Claude Opus 5.6 for a story and prints nothing until the whole reply is back. Its current code collects one message and filters the content blocks for text:

```ruby
anthropic = Anthropic::Client.new
message = anthropic.messages.create(
  max_tokens: 1024,
  messages: [{role: "user", content: "Tell a short story about a lighthouse"}],
  model: :"claude-opus-5-6"
)
message.content.each do |block|
  puts block.text if block.type == :text
end
```

To show words as they arrive, switch to streaming, which the SDK supports over Server-Sent Events (SSE).

1. Replace `create` with `stream`. The `max_tokens`, `messages`, and `model` arguments carry over. The model below is written as the constant `Anthropic::Model::CLAUDE_OPUS_5_6`, an alternative to the symbol form.
2. Replace the loop over `message.content` with the `text` helper, which yields only the text.
3. Use `print` so that the pieces join up on screen.

```ruby
stream = anthropic.messages.stream(
  max_tokens: 1024,
  messages: [{role: "user", content: "Tell a short story about a lighthouse"}],
  model: Anthropic::Model::CLAUDE_OPUS_5_6
)
stream.text.each { |text| print(text) }
```

A program that cares about the events themselves iterates the stream object directly. Swapping the last line for the following one prints the type of every streamed event:

```ruby
stream.each { |message| puts(message.type) }
```

The `text` iterator is one of several conveniences on `anthropic.messages.stream(...)`, which also offers accumulation and SDK-specific events.